While importing her data on a new laptop, Ingrid, a GIS developer, is shown the commands for the local tools she had hooked up to Claude. She is tempted to click through without reading.

These are her local MCP servers. The export zip file from Claude Desktop for Claude for Government includes the commands and arguments of servers added under **Settings > Developer**, if the organization allows them through the **Let members add their own connectors** switch. Ingrid should click **Add** only if she recognizes every command, because the servers start right away.

After adding them, she has to enter their environment variable values again on the new computer. The arguments do travel in the zip file, which isn't encrypted, so anyone holding the file can read a key written in them.